`domino-distributed-computing` belongs to the Domino Data Lab plugin in the Claude marketplace and deals with distributed computing frameworks in Domino, including Apache Spark, Ray, and Dask clusters. The listing says that it covers cluster configuration, on-demand clusters, choosing between frameworks, and PySpark usage. It corresponds to the "Spark/Ray/Dask" item in the plugin's overall description.